Consider an application whose agents connect to an MCP server and work in a Git repository. On a newly installed self-hosted Claude Managed Agents server, configure both of those features first and create the agents afterward. They belong to a group of five features that need a server setting. The other three are web tools, environment variable credentials, and the Files API, and all five are off after installation.